Capturing the whole context of a Slack discussion means reading the thread, and the instruction Claude receives says to fetch full thread conversations "so you capture the complete discussion context." This is done for the most relevant search results on the requested topic. The tool for the job is `slack_read_thread`, and the instruction belongs to the `find-discussions` command of the Slack plugin that Anthropic's knowledge-work-plugins GitHub repository lists as partner-built.